A freelance developer named Tomás has answered a long interview about a bike shop's systems, skipping three questions. He worries that files will start appearing before he has seen what was assumed.

The `/scaffold-commerce-agent` command, part of the commerce-builder plugin in `anthropics/commerce-agents`, puts a checkpoint at Step 2b. It tells Claude to play the plan back in one message and get a yes before writing code. The plan lists the role or roles, the layout, the shell and client, and identity binding per surface. It marks each backend method as live, sandbox, fixture, stub (to be wired) or absent. It also covers sessions, posture (single store, marketplace or referral), each surface's renderer mode, the v1 flow index, the gates, and the reference tag or commit. Tomás finds his three skipped questions among the assumptions, which he can review before saying yes.